**I'm picking between Converse and InvokeModel for a long-running Claude tutoring app on Bedrock. Do any beta features tip the decision?**

Two of them point to InvokeModel. On Amazon Bedrock's `bedrock-runtime` endpoint, Resumable Messages and compaction on demand are both in beta, and both are reached through the InvokeModel API. Compaction on demand, which can summarize a conversation when you request it, must be called through InvokeModel and not Converse. It also works only on supported models, so confirm yours qualifies first. InvokeModel reads betas from the `anthropic_beta` array in the request body, not from a header, and the compaction beta is named `compact-2026-09-04`. Anthropic's SDKs and the `ant` CLI call InvokeModel on this endpoint.